An observatory's outreach team lets Claude read a telescope-booking server, and the sysadmin wants one copyable sequence for replacing the connection secret. The link is an MCP tunnel (research preview on Claude Platform) installed through Docker Compose with programmatic access, where the setup component authenticates through Workload Identity Federation.

He first increments `--token-version` for the `setup` service in `docker-compose.yaml`, since an unchanged value blocks rotation. Then, inside `mcp-tunnel/`:

```bash
export ANTHROPIC_FEDERATION_RULE_ID=fdrl_...
export ANTHROPIC_ORGANIZATION_ID=00000000-0000-0000-0000-000000000000
export ANTHROPIC_IDENTITY_TOKEN=...

docker compose run --rm setup

export TUNNEL_TOKEN=$(sudo cat data/tunnel-token)
docker compose up -d cloudflared
```

The zeros stand for his organization ID, and the identity token is a freshly minted OIDC JWT. Two more exports are conditional and go before the setup run: `TUNNEL_ID=tnl_...` only if it was set during install, and `ANTHROPIC_WORKSPACE_ID=wrkspc_...` if the federation rule is workspace-scoped.